"Prefer primary sources," a market-research agent tells Claude once per question. Its developer notices that the instruction lasts through server-side tool work but vanishes as soon as the app runs one of its own tools.

Both outcomes follow from how turn-scoped system messages work on the Claude API (`clear_at: "next_user_message"` on a `role: "system"` message, in beta with the `mid-conversation-system-clear-at-2026-08-21` header). Only a later user message clears one, which stops its text from reaching the model. An assistant turn paused with `pause_turn`, or a server-side tool loop, adds no user message, so the reminder still renders on that continuation.

In a client-side tool loop, the app returns results in a user message, and that counts even when it holds only `tool_result` blocks. To keep the reminder visible, append a new copy after each `tool_result` message and leave earlier copies in place.